**Q: I ran the cleanup cell at the end of the Claude Cookbook notebook "Building Custom Skills for Claude", and my test skills are still there. Is it broken?**

It worked as designed. In that Python notebook, published October 15, 2025, the helper `review_and_cleanup_skills(client, dry_run=True)` defaults to a dry run: it prints which of the notebook's uploaded custom skills it would delete and removes nothing. To actually delete them, pass `dry_run=False`:

```python
# Preview only (the default)
cleanup_summary = review_and_cleanup_skills(client, dry_run=True)

# Permanently remove the notebook's skills
review_and_cleanup_skills(client, dry_run=False)
```

In deletion mode, each skill goes through the notebook's own `delete_skill(client, skill["skill_id"])` helper, and the removal is permanent, so read the dry-run output first. Here `client` is the `Anthropic` client from the Python SDK.